# Worked example: a first session on the self-hosted Claude Managed Agents Compose stack

Suppose that the self-hosted Claude Managed Agents development stack is running under Docker Compose, that the `ant` CLI in your terminal points at it, and that an agent called `Quickstart agent` exists. The goal is to start a session and prove that its tools run in a sandbox container.

Creating the session takes two IDs: the agent's and the environment's. The Compose stack calls its environment `compose-sandbox`, so both can be found by name:

```bash
AGENT_ID=$(ant beta:agents list --format raw \
  --transform 'data.#(name=="Quickstart agent").id' --raw-output)
ENVIRONMENT_ID=$(ant beta:environments list --format raw \
  --transform 'data.#(name=="compose-sandbox").id' --raw-output)
```

With both values in hand, create the session and store the ID that comes back:

```bash
SESSION_ID=$(ant beta:sessions create --agent "$AGENT_ID" \
  --environment-id "$ENVIRONMENT_ID" --transform id --raw-output)
```

Next, attach the terminal to it:

```bash
ant beta:sessions connect "$SESSION_ID"
```

A chat view of the session opens. Type this message:

```text
Run `hostname` with the bash tool and tell me the output.
```

Look at the start of the hostname in the reply. On this stack it begins with `cma-sandbox-`, and the value is the name of the sandbox container in which the command executed. That prefix is the evidence that the tool call ran in a sandbox and not on your own machine.

When you are done chatting, press Ctrl+C. Doing so takes you out of the chat only, and the session continues to run.